The `version` path parameter of Download Skill Version Content, the beta Claude API endpoint at `GET /v1/skills/{skill_id}/versions/{version}/content`, is a string that identifies the skill version by its version ID. There is one exception. When a request carries the `skills-2025-10-02` beta header, versions are addressed by their Unix epoch timestamp instead, for example "1759178010641129".